Ingrid's TypeScript connector for a recruiting product lists candidates and adds notes. Recruiters now want to hand Claude a résumé and have it land on a candidate's record. Her first question is how the server says that it can take files at all.

It does so in its capabilities. File uploads from Claude use the experimental MCP extension File Uploads and Downloads, and a server advertises support by listing the extension's identifier under `extensions` with an empty `upload` object. With the low-level `Server` from `@modelcontextprotocol/server` 2.4.0:

```ts
const server = new Server(
  { name: "example", version: "1.0.0" },
  { capabilities: { tools: {}, extensions: { "io.modelcontextprotocol/files": { upload: {} } } } }
);
```

Advertising is one requirement among several. The server must serve MCP revision 2026-07-28 over Streamable HTTP, and Claude transfers files only for connectors that people add from the Connectors Directory.